**Q: I bought usage credits for my Claude Pro account, but I'm still seeing the warning that I'm close to my usage limit. Am I about to get locked out anyway?**

No. Usage credits let Pro, Max, and Ultra subscribers continue at pay-as-you-go rates after the plan's included limits are used up. When your plan makes that switch with usage credits enabled, the notification that you're approaching your usage limit may briefly stay on screen. As soon as your next request goes through on usage credits, the message changes to "Now using credits." You haven't been cut off, and you can keep working until you reach your monthly spend limit or your balance runs out with auto-reload turned off.